**Slash commands sent to a working session from the peek panel**

`/model`, `/effort`, `/rename`, and `/usage` run right away when sent from the peek panel to a working session in Claude Code's agent view (`claude agents`, research preview). Other replies join the session's message queue instead of interrupting the response, and take effect when queued input does. Other commands wait for the turn to end, even those that run immediately at a session's own prompt. A reply of exactly `/stop` is an exception that stops the session at once, and a shell job receives any reply as terminal input.